**Q: My switch statements over the link-status fields need default branches. What goes in them?**

The two fields take different defaults. For `connection_status`, treat the customer's status as unknown when the value is `null` or its `type` is one that you don't recognize. Don't record that case as linked or as unlinked. For `last_revoked_reason`, handle an unrecognized `type` as `other`.

Both rules apply to code that parses a Linked billing customer's status from the status check, `GET /v1/user_profiles/{id}`. Linked billing is part of Claude Platform OAuth, a Beta Service whose endpoints, parameters and behavior can change during the beta, so the parser should fall into these defaults and keep running when a value is unexpected.